A technical writer's Claude Code plugin must never leave the word "TODO" in a reply, in any capitalization. He has been scanning the output by eye, and his first automated attempt, a pattern starting with `(?i)`, uses syntax that isn't supported.

The `regex` grader in Claude Code plugin evals, run with `claude plugin eval`, fits this check. A grader is a pass/fail test on what Claude produced. This type takes `pattern`, `flags`, `match` and `target`, and it passes when the JavaScript regex `pattern` is found in the target. Inline `(?i)` isn't supported, so case-insensitivity goes in `flags: i`. To require absence, he sets `match: not_contains`:

```markdown
---
type: regex
pattern: TODO
flags: i
match: not_contains
target: last_message
---
```

The target `last_message`, Claude's final response text, is the default. For a check that needs exactly three matches, he would write `match: "count:3"` instead.